`POST /v1/agents/{id}/archive` is the archive endpoint for agents in Claude Managed Agents. An agent is the stored configuration that sessions reference by ID, and a session is a stateful interaction with that agent. Calling the endpoint makes the agent read-only. Sessions that already exist keep running after the call, but any new session is unable to reference the archived agent.